**I'm new to Claude Code. A survey asked to share my session, I agreed, and it said "Couldn't share the transcript." Is there another way to send it?**

Yes. Type this at the Claude Code prompt:

```text
/feedback
```

That command lets you send the transcript together with a description of what happened. Note that `/feedback` is unavailable in some environments.

The message you saw means the share from the survey prompt didn't complete, and one possible cause is a network or server error that stopped the upload. If other Claude Code requests are failing as well, check your network connection.